Kwame is writing a test fixture for code that reads an environment's job list, and two things confuse him: the word `type` seems to appear at two levels, and so does `data`. He wants a realistic sample to mock.

The example response of the Claude API's beta List Work Items endpoint, `GET /v1/environments/{environment_id}/work`, shows how the levels nest. The response's outer `data` is the array of work items. The sample work item has `type: "work"` and `state: "queued"`. Its `metadata` is an object with a string value. Its own inner `data` is an object holding an `id` and `type: "session"`. With other fields trimmed:

```json
{
  "data": [
    {
      "id": "id",
      "data": { "id": "id", "type": "session" },
      "metadata": { "foo": "string" },
      "state": "queued",
      "type": "work"
    }
  ],
  "next_page": "next_page"
}
```

Kwame's fixture keeps `"work"` on the item and `"session"` inside the item's `data` object.